**Q: Can I look at a protein structure I attached in Claude Science? A colleague on Enterprise says hers just shows text.**

Yes. On a computer, select the attached file in the chat and it opens in an interactive viewer. This works for protein structures, molecules, sequence alignments, genome tracks and notebooks.

What your colleague sees can be expected behavior. In HIPAA organizations and in some Enterprise organizations, including those that have the Compliance API turned on, an attached file of these types opens as plain text instead of in a viewer. On Team and Enterprise plans, interactive viewers also need **Artifacts** turned on, which an Owner can check under **Organization settings > Artifacts**.